**To keep one slow stream from being cut off, I planned to put a big `timeout` on my `Anthropic()` client. Any downside?**

There is a side effect: a `timeout` set on the client also changes the limit for your non-streaming requests. In the Anthropic Python SDK, a stream that has started fails by default after 5 minutes with no data. To change that limit for the one streaming request, pass `timeout` to `with_options()`. The value `None` means no limit.

```python
from anthropic import Anthropic

client = Anthropic()

stream = client.with_options(timeout=None).messages.create(
    max_tokens=1024,
    messages=[{"role": "user", "content": "Draft a project plan."}],
    model="claude-opus-5-6",
    stream=True,
)
```

Done this way, non-streaming calls from the same client keep their default timeout of 10 minutes.